When a Claude Code subagent, an agent team teammate, or a workflow agent has no model assigned through any other route, a default can fill the gap. You supply that default in the environment variable `CLAUDE_CODE_SUBAGENT_MODEL`, using either a full model name or an alias like `haiku`. One value adds nothing: `inherit` is treated as if the variable were unset.

```json
{
  "env": {
    "CLAUDE_CODE_SUBAGENT_MODEL": "haiku"
  }
}
```